**The `id` of a plugin marketplace**

The `id` field on a plugin marketplace object is a string that identifies the marketplace, and it begins with the prefix `marketplace_`. List Plugin Marketplaces (`GET /v1/organizations/plugin_marketplaces`), which the Plugins API offers to Claude Enterprise organizations only, returns one for each item in its `data` array:

```json
"id": "marketplace_01HxQ3v9KpZ2mTn8RwLc4Ys7"
```